A Claude Platform on AWS client, such as `AnthropicAWS()` in the Python SDK, behaves like the regular `Anthropic()` client once it has been constructed. It offers the same calls, including `client.messages.create(...)` and the beta `client.beta.sessions.*` methods, and it takes bare model IDs with no provider prefix.

```python
from anthropic import AnthropicAWS

client = AnthropicAWS()
client.messages.create(
    model="claude-sonnet-5-6",
    max_tokens=1024,
    messages=[{"role": "user", "content": "Hello"}],
)
```